A first request has a task and no tool output yet, while later requests in an agent loop often return tool results in their newest `user` message. Anthropic's way of showing time to Claude API agents treats these differently. After the task on request one, the time gets a separate text block. With tool results present, the time is written inside the last result: its text, a blank line, then the marker. In both cases the marker is the elapsed-time clock, a whole-seconds value like `[elapsed 252s]`.